Suppose a team sends a request through Claude Platform on AWS in a workspace with the beta Enterprise Frontier Safeguards (EFS). The prompt, the response, and the model reasoning are encrypted in Anthropic's format as Sealed Safety Data, which the team can't read. That data is retained for up to 28 days, measured from the sending of the request. EFS names this limit the retention period.